Variation is the enemy in manufacturing, and data is the way to fight it. One CEO gave this as the idea common to Six Sigma and the quality teachings of W. Edwards Deming, the two foundations of his company's culture for decades. A line that runs the same way every day, he said, makes a good product at a good cost, while a drifting line does not. Of generative AI he said, "It's the most powerful tool for fighting variation we've ever had." The speaker was David Humphreys of TAMKO Building Products, in an Anthropic customer story.